`onUserJoin` and `onActiveSpeaker` are two Zoom Meeting SDK events whose data differ in shape, according to the Pattern 3 example in the partner-built Zoom plugin (anthropics/knowledge-work-plugins). The data for `onUserJoin` carries `userId` and `userName`. The data for `onActiveSpeaker` is an array of `{ userId, userName }` objects, which the example suggests using to highlight the speaker.

```javascript
ZoomMtg.inMeetingServiceListener('onUserJoin', (data) => {
  // data.userId, data.userName
});

ZoomMtg.inMeetingServiceListener('onActiveSpeaker', (data) => {
  // data: [{ userId, userName }]
});
```